**Q: Only 30,000 requests, but each carries a long document and the total is about 400 MB. One Claude batch? Also, how long can I leave the output sitting there?**

One batch won't hold it. Claude's Message Batches API allows up to 100,000 requests or 256 MB per batch. Your request count is well under the first limit, but 400 MB exceeds the second, so divide the work into at least two batches that each stay within 256 MB.

Results are available for 29 days, and the count starts when the batch was created, not when it finished. A batch can take up to 24 hours to process, and that time comes out of the 29 days. Fetch the results and store your own copy before the window closes.